**An edited stack name ends the deploy before it starts**

Running the CloudFormation deploy with a stack name that doesn't match `RoleDigest` stops it immediately, with no changes made. For Enterprise Frontier Safeguards (EFS) customer-owned storage, in beta, the remedy is the unedited command from **Connect storage** in the Claude Console. Had you been updating a differently named stack, keep it untouched and ask your Anthropic account team instead. You can recognize this failure by an error about `Fn::Select`.